The firmware team behind a robotics kit wrote helper agents for testing and documentation, and a developer is now drafting rules for when the main Claude agent should call each one. Most of that is unnecessary. Claude's latest models orchestrate subagents (helper agents that take delegated work) natively, spotting tasks that benefit and delegating without being told. The developer's job is to make the subagent tools available and describe them well in the tool definitions.

What needs monitoring is overuse. Claude Opus 4.6 has a strong tendency to spawn subagents where a direct approach would do, for example exploring code through a subagent when one grep call is faster and sufficient. Claude Opus 5 also delegates more readily than prior models. If the traces show that pattern, the fix is explicit prompt guidance on when subagents are and aren't warranted.